After every run of a board game publisher's rules-checking agent, a script hurries to copy the conversation to disk. The developer wrote it in the belief that, because the tools execute on the publisher's own servers, the record disappears when the run ends.

The belief is mistaken. The agent uses custom tools in a self-hosted sandbox on Claude Managed Agents (beta), where sessions are stateful resources. Their transcripts persist until you delete them, so the script has no deadline to beat, and removing old transcripts is a deliberate step for the developer.

Managed Agents, this feature included, is also not eligible for zero data retention (ZDR). There is a single exception: self-hosted Managed Agents under Legacy ZDR. Hosting the sandbox yourself does not confer eligibility outside of Legacy ZDR.